# Code review: collecting deliverables after a Managed Agents outcome (Python)

This Python SDK snippet runs after a Claude Managed Agents session has finished an outcome, the beta feature in which an agent revises its work until a grader accepts it against a rubric.

```python
files = client.beta.files.list(scope_id=session.id, betas=["managed-agents-2026-04-01"])
for file in files:
    print(file.id, file.filename)

if files.data:
    content = client.files.download(files.data[0].id)
    content.write_to_file("/tmp/output.txt")
```

**The `betas` argument should stay.** Beta headers unlock experimental features and new model capabilities that have not yet joined the standard API. Outcomes need `managed-agents-2026-04-01`, and filtering a Files API list by `scope_id` needs the same value on the list request. For that reason the call goes through `client.beta.files` and names the header explicitly.

**The list can lag behind the session.** Files sometimes show up a few seconds after the session goes idle. When an expected file is missing, the code should wait briefly and list again.

**Outputs and inputs are separate flows.** The snippet retrieves what the agent wrote to `/mnt/session/outputs/` in the sandbox. Giving the agent material to work on goes the other way: the developer uploads files and mounts them in the sandbox, where the agent reads and processes them.

**Nothing here removes the transcript.** A Managed Agents session is a stateful resource. Downloading a deliverable does not end that state, because the session's transcript is kept until the developer deletes it. If the author expects the transcript to be gone after this step, a deletion has to be added to the workflow.